**Claude Science: where it lives now**

Claude Science is no longer a separate desktop program. The standalone Claude Science desktop app has closed, and Claude Science has moved into Claude, where it is available to turn on. Anyone who worked in the standalone app before it closed can add that earlier work to Claude by visiting claude.ai/move-claude-science.